**How to connect your calendar, email and CRM to Claude**

A connector links Claude to a tool your team already uses. With one in place, Claude can search the app and take actions in it for you, which saves you from copying details from one app into another. For sales work, set connectors up as follows.

1. **Connect calendar and email first.** If your team works in Outlook, connect Microsoft 365, which covers both email and calendar.
2. **Connect the CRM next.** It comes after calendar and email in the recommended order.
3. **Know what access you have granted.** Claude works through your own account in every connected tool. Its access in that tool matches yours.
4. **Look at your permission setting.** It determines whether Claude asks for your approval before an action such as saving a draft or changing a record.
5. **Check scheduled tasks separately.** A scheduled task has an approval mode of its own, and a newly created one may be set to act without asking. Open each task once you have created it and confirm its mode.

Steps 3 to 5 answer two different questions. Your account decides what Claude is able to reach in the calendar, mailbox or CRM. The permission setting, or a scheduled task's approval mode, decides whether Claude asks you before it acts there.